Anthropic's mcp-builder skill, in the Implementation Quality part of its Python MCP quality checklist, sets three requirements about consistency and reuse. Return types must be consistent across similar operations. Outputs must be properly validated and formatted. Common functionality must be extracted into reusable functions. The last item matches the guide's advice on composability, which says never to copy-paste similar code between tools and to move logic into a function once it is being written a second time.